The `role` field of an entry in the `messages` array of the Claude Messages API can be `user`, `assistant` or `system`. User and assistant messages share the content type `MessageContentParam`. A message with the `system` role is narrower: its `content` is either a string or an array of text blocks (`TextBlockParam`).

```json
{"role": "system", "content": "Answer in plain English."}
```